**Turning an expected $5 run into a limit**

You estimate that one agent run should cost about $5 and want a ceiling to match. Claude Managed Agents (beta) takes the amount in cents, so the value to enter is "500". Each session should have such a cap, and so should each deployment. It also helps to learn when the ceiling is hit, which is why a webhook alert is recommended for that moment. The field holding the cap is `budget`, or `Budget` in the C# and Go SDKs.